**I'm estimating a ticket called "swap old Claude model IDs". The code starts Claude's replies with `{` in a trailing `assistant` message to get JSON. Is this a one-line change?**

Budget for more if the old ID is Claude Opus 4.5 or Claude Sonnet 4.5. On Anthropic-operated platforms, Opus 4.5 is deprecated and Sonnet 4.5 is retired. That trailing `assistant` message is a prefill, and the recommended replacements for both models don't accept one, so the Messages API would return a 400 error.

Remove the prefill and end `messages` with a `user` message. For JSON that follows a schema, switch to structured outputs. For other formats, describe the format in the `system` field, and check the response text in code, because a system prompt instruction doesn't guarantee how the response starts.